`references/thresholds.md` is the thresholds reference of binder-gauntlet, a skill for designing and checking de novo miniprotein binders in the anthropics/life-sciences GitHub repository. The file tells Claude to use its binder-evaluation cut-offs "as the literature's conventions, not as laws" and to quote the originating paper whenever it applies one. For a quantity that has no listed threshold, Claude is to report the value and compare it with controls or reference proteins.